**How Claude may know where "local" is**

A request for results tied to a person's own area can be answered with that person's location in mind: Claude may use it, inferring the place from the IP address. This may happen when someone asks for localized results through web search, the internet lookup feature of the Claude apps that is available on models including Fable 5.2, Opus 4.8 and Haiku 4.5.